Imagine a TypeScript service with a background job that calls Claude often, where the team has no use for OpenTelemetry spans from that job but keeps tracing its main request path. The job can get its own `@anthropic-ai/sdk` client with tracing switched off, and the registered tracer provider stays in place for the other client. The switch is made in the constructor with `openTelemetry: false`.

```typescript
const jobClient = new Anthropic({ openTelemetry: false });
```